**Questions and answers: the demo and deployment coverage in Anthropic's financial services webinar**

*What is the session called, and how is it offered?*
Its title is "Claude for Financial Services: Putting agents to work," and Anthropic offers it on demand.

*How does Anthropic characterize it?*
Anthropic calls it "a practitioner's session on Claude capabilities specifically for financial services." The webinar shows Claude handling analyst- and operations-grade work, and it explains how to deploy an agent against common workflows using the data and tools already in place on a team.

*Does it show agents running?*
Yes. The webinar includes a working demo of Claude agents on representative financial services workflows, and those workflows are run end to end.

*Which kinds of workflow appear in the demo?*
Both deal-side and operations workflows are represented. The agents work on the documents and data those workflows actually use.

*What does it say about putting an agent into a financial services environment?*
It covers what standing up an agent there takes, naming access, controls and oversight. Deployment patterns are covered too, specifically the ones that Anthropic says it has seen get a first agent into daily use fast.

*How do the demo and the deployment material differ?*
The demo shows agents carrying out deal-side and operations workflows from start to finish. The deployment material turns to the requirements around such an agent and to the patterns for getting a first one into daily use.